Once a change is finished in Claude Code, Claude can take on the next steps: opening the pull request, reviewing it, and working on feedback and failing checks for as long as the session remains open. Native Windows does not get monitoring. The command that does this, described by Anthropic on November 23, 2026 as new and rolling out, is `/ship`.